AI Fluency for Scientists (beta) on Claude Academy has learners build three things. The first is a workspace where Claude already knows their research, so they stop explaining it. The second is an agent that finds the new papers in their field and reports every week. The third is a five-task benchmark that shows whether a new model is better at their work.